**Q: I assumed a design skill for Claude would want animation everywhere, like every section fading in and every card reacting on hover. Is that what the frontend-design skill asks for?**

No, it advises against that. The frontend-design skill in anthropics/claude-plugins-official says fade-and-slide-up entrances on each section and hover transitions on every card are the generic default and read as AI-generated. Motion that the user hasn't triggered should be used sparingly, deliberately and only to draw attention. In the skill's view a single orchestrated moment, such as one page-load sequence or one reveal, lands better than scattered effects.

Motion that answers a person's action is treated differently. Animation on opening, expanding or confirming is welcome when it shows what changed.